**The setup token was only used at install time. Can we ignore it and revoke just the connect token when retiring a Claude Enterprise MCP tunnel install?**

Revoke both. After the install is stopped, ask an Owner (Owner or Primary Owner) to go to the tunnel's page, find the tokens by name and revoke them: the install's own connect token and any setup token that it got.

A shared connect token is the exception. If another install uses the same one, keep it for now. Complete the last removal step, deleting the departing install's credentials, and then finish by replacing the connect token on that other install. Giving each install its own connect token avoids this, because revoking one keeps the others connected.